# Spotting the console exporter in each language's OpenTelemetry install

An application that wants to trace Anthropic SDK calls to Claude, and that doesn't use the OpenTelemetry SDK yet, installs that SDK with a *console exporter*. The console exporter prints spans, the records of single operations. The installs below come in addition to the latest Anthropic SDK, and they fall into two groups by how the packages are named.

**The output target shows in a package name.**

- C# has one package: `dotnet add package OpenTelemetry.Exporter.Console`.
- Go pairs the SDK with its stdout trace exporter: `go get go.opentelemetry.io/otel/sdk go.opentelemetry.io/otel/exporters/stdout/stdouttrace`.
- Java's build takes `io.opentelemetry:opentelemetry-exporter-logging` next to `io.opentelemetry:opentelemetry-sdk`, with the latest Maven Central version for both.
- Rust has three crates: `cargo add opentelemetry@0.33 opentelemetry_sdk@0.33 opentelemetry-stdout@0.33`. The 0.33 has to match the version in the name of the Anthropic crate's Cargo feature, `opentelemetry-0_33`.

**No package name mentions an exporter.**

- Python: `pip install opentelemetry-sdk`
- Ruby: `bundle add opentelemetry-sdk`
- PHP: `composer require open-telemetry/sdk`
- TypeScript, with four npm packages:

```bash
npm install @opentelemetry/api @opentelemetry/sdk-trace @opentelemetry/context-async-hooks @opentelemetry/core
```

Python shows how the second group works. After the single install, the exporter is imported from the OpenTelemetry SDK itself:

```python
from opentelemetry.sdk.trace.export import ConsoleSpanExporter, SimpleSpanProcessor
```